To move beyond Claude's built-in skills and author a specialized one, a developer can study three worked builds: a calculator for financial ratios, a skill holding a company's brand guidelines and, at the advanced level, a financial modeling suite. These builds, plus material on security considerations and best practices, make up the third notebook of Anthropic's Claude Skills Cookbook, "Custom Skills Development," in the file `notebooks/03_skills_custom_development.ipynb`.